**`defaultModelEffort`, `alwaysStartWithDefaultModel`, `modelCatalogEnabled` and `modelCatalogUrl` (Claude Desktop)**

These four MDM keys, used for plist or registry deployment, were added in Claude Desktop v2.110.0 (2026-09-15). `defaultModelEffort` sets the default model effort to `low`, `medium`, `high`, `xhigh` or `max`. `alwaysStartWithDefaultModel` is a boolean for always starting with the default model. `modelCatalogEnabled` is a boolean for model catalog metadata, and `modelCatalogUrl` is a string holding the model catalog URL. Local-file and bootstrap JSON configuration groups them under `models`:

```json
{
  "models": {
    "defaultEffort": "<low|medium|high|xhigh|max>",
    "alwaysStartWithDefault": "<boolean>",
    "catalogEnabled": "<boolean>",
    "catalogUrl": "<string>"
  }
}
```